The `billing_policy` field is what makes the Linked billing beta header necessary on a Claude API request. Linked billing is the beta Claude Platform OAuth feature in which a customer's Claude organization pays for usage in your product. A request that contains `billing_policy` needs `user-profiles-billing-2026-10-01`. A request with no `billing_policy` field doesn't need that header, even when it comes from the same app.